The `<plugin>` argument of the Claude Code `claude plugin` shell subcommands accepts two forms: a bare plugin `name`, or the qualified `name@marketplace`, which also identifies the marketplace offering the plugin. Use the qualified form when two marketplaces offer the same name. Two subcommands, `configure` and `restore-set-aside`, take only the qualified form.

```bash
claude plugin install formatter
claude plugin install formatter@my-marketplace
```